The sales plugin, part of Anthropic's anthropics/knowledge-work-plugins repository, helps Claude research prospects, prep for calls, review a pipeline, draft outreach and build competitive battlecards. Connectors link Claude to external tools, and the sales plugin lists nine of them: Slack, HubSpot, Close, Clay, ZoomInfo, Notion, Jira, Fireflies and Microsoft 365.